If you try to duplicate a Claude Code conversation and get a forked subagent rather than a new background session, check whether agent view has been turned off. Agent view, in research preview, is where background sessions are listed, and turning it off changes what one command does: `/fork` stops copying the session into the background and launches a forked subagent.